A photographer finds her images on a travel company's website and asks her lawyer to sue this week. She has never filed any paperwork for the photos. The copyright infringement template in the claim-chart skill of Anthropic's claude-for-legal repository shows why he has a step to take first. It cautions that registration, or preregistration, is required before filing an infringement suit, citing *Fourth Estate Public Benefit Corp. v. Wall-Street.com, LLC*, 586 U.S. 296 (2019).

The baseline, drawn from 17 U.S.C. § 501, has two elements: ownership of a valid copyright, and copying of constituent elements of the work that are original. The template also notes that substantial similarity analysis varies by circuit. The lawyer addresses registration before filing, checks his circuit's approach to substantial similarity, and confirms the two elements against the governing statute or pattern instruction before mapping evidence.